**Is there a Fundraise Up plugin I can add to Claude?**

Yes. Fundraise Up for Organizations is listed in the plugins section of the Claude marketplace, at claude.com/marketplace/plugins/fundraise-up-for-organizations, and its page has an "Add to Claude" button. The tagline on the listing reads "Turn your fundraising data into actionable insights, right in your AI chat." Fundraise Up describes the plugin as a link between an AI assistant and an organization's fundraising data, and the listing names 24 tools that cover things such as donations, supporters, recurring plans and campaigns.